Before planning to continue paused Claude turns on Bedrock, check two things. First, the deployment must be outside AWS GovCloud, whether it uses Amazon Bedrock or Amazon Bedrock (bedrock-runtime). Second, an application on bedrock-runtime has to call InvokeModel, since Converse is excluded. With those conditions met, Resumable Messages is available on both in beta.